**`batches()` in the Anthropic Java SDK**

`batches()` is reached from `messages()` on an `AnthropicClient`, which gives the full path `client.messages().batches()`. That namespace holds the Java SDK's support for message batches, the Claude API feature known as batch processing. Batches can be listed and paged through with the SDK's pagination support. The `client` object is an ordinary `AnthropicClient`, the same kind used for single message requests:

```java
import com.anthropic.client.AnthropicClient;
import com.anthropic.client.okhttp.AnthropicOkHttpClient;

AnthropicClient client = AnthropicOkHttpClient.fromEnv();

client.messages().batches(); // namespace for message batches
```